`parent_thread_id` and `workflow_run_id` are two fields on each thread returned by `GET /v1/sessions/{sid}/threads` in Claude Managed Agents (beta). `parent_thread_id` is null for the primary thread, which is the session-level event stream and which appears in the list along with the other threads. `workflow_run_id` is null everywhere except on threads that belong to a dynamic workflow run, a job with many pieces that the agent starts. The Python SDK fetches the list like this:

```python
threads = client.beta.sessions.threads.list(session_id)
```